The list in claude.ai shows two certificate authorities (CAs), the fingerprints gathered from a garden-center chain's deployments match only one, and the team lead's instinct is to remove the stranger and close the ticket.

On a Claude Enterprise MCP tunnel, an unaccounted entry under **Certificates** has two possible readings, and they are handled in order. It may be an old CA that one of the installs still serves. The procedure for revoking an unused certificate, which the engineer follows together with an Owner, rules out that case first.

If that check finds no explanation, the team also follows the response for a compromised MCP tunnel. This applies even when the Owner has already revoked the CA. A setup token's holder can add a CA until the token is revoked or expires, and revoking the token doesn't remove a CA that it added.